**My script sends its filters on the first call only, since I figured the cursor remembers them. Page two of the increase requests list now fails with a 400. Why?**

The cursor has to match the filters on the call that uses it. When paging through `GET /v1/organizations/spend_limit_increase_requests` in the Claude Enterprise Admin API (public beta, Enterprise organizations with usage credits enabled), a `page` cursor that doesn't match the current `status[]` or `actor_ids[]` values returns 400 "page cursor does not match current query parameters". Keep those values the same on every page. A separate 400, "page cursor was issued by a different API version; restart pagination", means the cursor came from another API version, so begin again from the first page.